Claude Fable 5's system card is shared with Claude Mythos 5: one document covers both models. It is hosted on anthropic.com, not on platform.claude.com where the Claude Platform docs live, and its URL is https://www.anthropic.com/claude-fable-5-mythos-5-system-card. The card holds safety evaluations and deployment decisions for the two models. Claude Mythos 5 is the model offered separately for defensive cybersecurity workflows, available only to organizations verified through Anthropic's verification programs, and it has the same specifications and pricing as Claude Fable 5.